**MCP `configs` names need upkeep**

The names in an MCP toolset's `configs` (C#, Go: `Configs`) tie per-tool settings to the tools of an AgentCore Gateway. In Claude Managed Agents on Amazon Bedrock (beta), check them against the gateway's tool list again whenever its tools or targets change; targets are what you put behind the gateway. A name that matches no tool raises no error and has two risks. A tool that you meant to disable can stay enabled. Under the `auto` or `always_allow` permission policy, a call that you meant to hold for approval can run without it.